**Q: I have markdown docs with `##` headings. What's a short way in Python to get one piece per section for retrieval with Claude on Vertex AI?**

Split on the section headers with a regular expression. This is structure-based chunking, where a RAG (Retrieval Augmented Generation) pipeline divides a document along its own organization:

```python
import re

def chunk_by_section(document_text):
    pattern = r'\n## '
    return re.split(pattern, document_text)
```

The pattern `r'\n## '` matches a newline followed by two hash marks and a space, and `re.split` returns the pieces of text between those matches. The function depends on that header format being present. Plain text files, PDFs or user-uploaded documents might not have clear structural markers to split on.